An invoice-processing service sends Claude a short instruction followed by a different scanned invoice on every call. Input dominates the bill, and the team lead assumes that reusing earlier input at a discount will erase most of it.

Prompt caching on the Claude API only reprices input that is shared and byte-stable across requests. Payload unique to one request, like each invoice, can never be served from the cache. To size the savings ceiling (the most caching could save), the team blends two things: the measured `uncached_input_tokens` from its usage data, and a profile of the code showing which parts of the request are actually shared. The token count alone overstates the opportunity, since it includes every invoice. Here the code shows mostly payload, so the ceiling is small. It would also be small on a workload that was already well cached.